Automatic retries won't clear one kind of 400 error on Claude Fable 5.2. It arises when code alters the `system` prompt, the `tools`, or an earlier message and then returns a `thinking` block that was produced under the old version; resending the same body repeats the mismatch. If Claude Code, claude.ai, Claude Managed Agents or the Claude Agent SDK manages the history, there is nothing to change. Code that assembles `messages` itself has to satisfy this test, called the prefix check.